**A thousand subleases on Claude Haiku 5.5**

*We're a tiny team with a tiny budget, and we've inherited about a thousand very long subleases. If we went with Claude Haiku 5.5, what would we be looking at?*

Roughly $61.75 USD, going by Anthropic's legal summarization guide, if each agreement runs to 300,000 characters. An agreement of that size is estimated at 108,000 input tokens, which is over 100,000, so Claude Haiku 5.5's long-prompt prices apply.

Input accounts for $54: 108,000 tokens per agreement at $0.50 per million, times 1,000. Output adds $7.75: 3,100 tokens per summary, including thinking, at $2.50 per million, times 1,000.

Leave some slack in the budget. How long a summary comes out depends on the document and varies from run to run, so the real bill might not match.